**Q: Drawing a diagram of Claude Enterprise MCP tunnel 3.0.0. I have setup running out of the tunnel client image and creating the CA. Is that right, and what key type should I label?**

**A:** Move the setup box to the other image. In release 3.0.0 (December 15, 2026), the setup component ran from the proxy image, `tunnel-gateway` `v1.0.0`. The tunnel client image, `tunnel-client` `v0.4.9`, was not the one that ran it, and the release listed no separate setup image.

For the label, write ECDSA P-384. A certificate authority (CA) that the setup component created in that release used ECDSA P-384. Keep the label on a setup-created CA, because that is the case the algorithm was stated for.